**tl;dv: From Meeting Recaps to Meeting Intelligence**

tl;dv is a small software company based in Europe whose platform specializes in meeting intelligence, meaning the extraction of useful findings from what is said in meetings. It is a customer of the Claude Platform and the subject of a Claude customer case study.

The company emerged in the wake of the 2020 boom in remote work, when the need to manage virtual meetings efficiently was growing. Its first product handled three jobs for video meetings automatically: recording them, transcribing them and summarizing them. tl;dv soon saw that AI could do more for the platform, but it faced challenges in giving users insights that were fast, accurate and actionable. Those difficulties led it to Claude.

What changed most was the scope of the analysis. Customers no longer received only simple summaries. They got customized reports that picked out trends across weeks' worth of meetings at once and offered concrete recommendations. The case study describes this depth of analysis as turning tl;dv from a basic transcription service into a business intelligence tool.

Raphael Allstadt, co-founder and CEO of tl;dv, described the shift in similar terms. At first, he said, the platform made meetings more efficient by automating follow-up resources. Once Claude was incorporated, tl;dv could synthesize insights across multiple meetings and deliver actionable recommendations. "With Claude, our platform evolved from a meeting recap tool to a powerful intelligence engine," Allstadt said.